**Cognitive Services User role for keyless Foundry sign-in**

Cognitive Services User is the Azure role that admins grant, on the Microsoft Foundry resource, to users or groups who will use keyless sign-in in Claude for Microsoft 365. The Claude Office add-in uses the role only to send requests to Claude deployments. The role itself reaches further: holders can list the resource's API keys, each of which gives full access to the resource, and can use every other data action, such as reading agent threads and messages or reading connection credentials. Review the role's entry in Microsoft's list of built-in AI roles before assigning it.